**Unity training sim, live instructor over Zoom Video SDK. How do trainees get matched to their group?**

Through tokenized joins. In the Unity scenarios of the `video-sdk` skill in the partner-built Zoom plugin for Claude, found in Anthropic's `knowledge-work-plugins` repository, the training simulator pattern has "Tokenized joins mapped to training cohorts." A tokenized join is one where a participant enters the session with a token, and a cohort is a group of trainees. The other half of the scenario, which is titled "Training simulators with live instructor," concerns where the teaching happens: the instructor-led session is embedded into the simulation environment itself.